Five advantages over older text-to-speech-plus-lipsync chains are claimed for building a talking-avatar promo as multiple Seedance 2.0 reference-to-video segments: each segment gets native audio, the voice stays continuous, and the method does well on cost, speed and visual coherence. That argument comes from the UGC video pipeline of the QuickDesign skill, found in the GitHub repository anthropics/claude-plugins-community under `quickdesign/skills/quickdesign/pipelines/ugc-video.md`.